Claude Console accounts are required for building with Claude Managed Agents, the beta feature for autonomous agents, on the Claude API. New users sign up at https://platform.claude.com/, and existing users sign in at the same address. The account alone is not enough, because an authentication option has to be chosen as well. One choice is signing in through the `ant` command-line tool. Another is creating an API key and setting it in the `ANTHROPIC_API_KEY` environment variable. Following the steps for a single option is sufficient.